A customer support manager has taught Claude his team's process for turning ticket exports into a weekly trends report. It worked well on the one example he tried, and he is tempted to stop checking the results and let the whole team depend on it.

Claude Cowork acts on a person's behalf, and working safely in it calls for more than one good run. The first habit is reviewing Claude's plans, and the second is reviewing its outputs. The third applies to skills, which a person builds for recurring processes like this report: validate a skill with evals (evaluations) before relying on it. The manager should therefore run evals on his report skill first, then keep reading the plans and the finished reports. The Claude Academy course "Introduction to Claude Cowork" covers this under "Sharing and safety in Claude Cowork."